**Rate card for a cost calculator**

*Writing a small script to estimate Claude Opus 5.5 spend. Which constants do I need, and does batching discount only the input side?*

Batching discounts both sides: Batch API requests to Claude Opus 5.5 are 50% off on input and on output. The rates per million tokens (MTok) are:

| Item | Price |
| :-- | :-- |
| Input | $4 |
| Output | $20 |
| 5-minute cache write | $5 |
| 1-hour cache write | $8 |
| Cache read | $0.20 |

Here is a test case for your script. An uncached job with 2M input tokens and 500k output tokens costs $8 plus $10, or $18. Sent through the Batch API, the same job costs $9.